"The follow-up went out only two minutes after the answer arrived, so why did we pay full price again?" asks the developer of a grant-proposal drafting tool on the Claude API. Each chapter takes 4 minutes to generate, and the funder's guidelines sit in a cached prefix.

The clock started earlier than the developer assumed. In Claude prompt caching, an entry's lifetime (TTL) is measured from the start of the request that writes or reads it, and generation time counts against it. After a 4-minute generation, about 1 minute remains for the next request to start before a 5-minute entry expires. Here the start-to-start gap was 6 minutes.

A gap in the 5-60 minute range suits the 1-hour TTL, `"cache_control": {"type": "ephemeral", "ttl": "1h"}`. On Claude Fable 5.2, Claude Fable 5.1 and their Mythos counterparts, a `max_tokens: 0` keep-alive on the 5-minute TTL is usually cheaper.